`bucket_name` and `project_number` are the two string fields that identify a bucket in the `buckets` map, part of the `storage` parameter of the Claude API's beta Update Google-Managed Project Data Controls endpoint. `bucket_name` is the bucket's Cloud Storage name. `project_number` is the number, in decimal, of the Google Cloud project that holds the bucket. A bucket that is in use, or was in use recently, causes `storage_in_use` (HTTP 409), and the caller must name a different one.

```json
{ "project_number": "123456789012", "bucket_name": "my-us-bucket" }
```